A startup's sole engineer is comfortable in several programming languages and plans to have an AI model write much of a new connector between LLMs and his invoicing product. He has not decided which language to use.

The recommended stack in Anthropic's mcp-builder skill, a guide in the anthropics/skills repository for creating MCP (Model Context Protocol) servers, names TypeScript. The skill gives two reasons about the platform: high-quality SDK support, and good compatibility in many execution environments, with MCPB as its example.

It adds a reason that bears on his plan: according to the skill, AI models are good at generating TypeScript code, benefiting from the language's broad usage, static typing and good linting tools. TypeScript is the recommendation rather than the only option, since the skill also covers servers written in Python with FastMCP.